Four checks make up a quick diagnosis of a Zoom CoBrowse SDK problem: whether the SDK script or package has loaded, whether the server generates role-specific JWTs (JSON Web Tokens), whether token expiry and clock skew are valid, and whether the session PIN flow between customer and agent works. This checklist comes from the "Common Issues" troubleshooting file in the cobrowse-sdk skill of the partner-built Zoom plugin for Claude.